**New hire accepted. Does the small-business plugin push them into Gusto automatically?**

It shouldn't. The hiring-screener skill in Anthropic's small-business plugin names auto-creating the payroll record as a failure mode, and its example of the mistake is pushing a new hire to Gusto as one more step on the onboarding checklist. The skill tells Claude to follow a different order: show the exact values, confirm each one with the business owner, and hand off only after that. The caution is there because values such as pay rate, classification and start date carry legal and tax consequences.